Every test passed, so the developer of a chess-analysis site concluded that all of his OpenAI request options carried over to Claude. His suite only checks that a reply arrives, and one option under test is `reasoning_effort`.

A successful reply from Claude's OpenAI SDK compatibility layer does not show that each field took effect. The layer ignores `reasoning_effort`. Some unsupported inputs return a 400 error, such as an `input_audio` content part, but most other unsupported fields are ignored without any error. He should look up each field he sends in the layer's list of request fields.

Thinking, Claude's reasoning feature, follows its own rules in this layer. On Claude 5 and later models and Claude Mythos Preview it is on by default, and the `thinking` field is omitted. Other models take `thinking` set to `{"type": "enabled", "budget_tokens": N}`.